Missing dedupe or idempotency logic, the code that keeps repeated events from being processed twice, is the cause to suspect when a Zoom WebSockets integration sees event storms or duplicates. If the socket is connected yet silent, either the wrong events were selected or nothing has happened to trigger them. Refused or closed connections trace to the token being invalid, the URL being wrong or a problem in the subscription config. These pairings make up the "Fast Decision Tree" in the WebSockets runbook of the partner-built Zoom plugin for Claude.